One hundred is the most External Storage resources that a Workspace can have attached in the Claude API, counting different resources over the Workspace's lifetime. Each resource in this beta feature is a bucket that the organization registered from its own cloud account. Detaching storage does not remove it from the count, because it keeps counting until it is deleted. A Workspace at the limit of 100 gets HTTP status 400 with the error code `storage_attach_limit_reached`:

```
error_code: "storage_attach_limit_reached"
```